**Could I spot repeat Claude Managed Agents webhook deliveries by hashing all the request headers together?**

That hash would differ on each retry, because the `webhook-timestamp` header is re-stamped on every delivery attempt. The stable value is the top-level `event.id`, which equals the `webhook-id` header and stays the same across all attempts for one event. Since an endpoint can receive the same event more than once, dedupe on that ID. In a Python Flask handler:

```python
event = client.beta.webhooks.unwrap(
    request.get_data(as_text=True),
    headers=dict(request.headers),
)
if event.id in seen_event_ids:
    return "", 204
seen_event_ids.add(event.id)
```

Here `unwrap()` verifies the signature and parses the event, and `seen_event_ids` is your own record of the IDs already handled.